Rules, folder paths and a user name are examples of the session details, called `safeguards`, that Claude Desktop on 3P can attach to requests along with an `anthropic-beta` value. Requests in Auto mode and Claude tab requests in Manual mode carry them while server-side Auto mode checks are enabled. The scope widens once Anthropic ends its built-in check of risky actions: anywhere Auto mode is allowed, browser actions in other modes can send them as well. The gateway key that enables these server-side checks is `inferenceGatewayAutoModeServerChecks`.